**Q: My manager wants something visual on test quality after every sprint. I believe Quality Supervisor's report card can cover a sprint rather than a fixed calendar period. Is that so?**

That's right. The `reporting-quality-pulse` component of the Quality Supervisor plugin builds a visual "Quality Pulse" report card for a Qase project, over any period that the user chooses. The Claude marketplace listing names six options: daily, weekly, biweekly, monthly, sprint, or a custom date range.

The report card takes the form of a styled HTML card. If a sprint isn't the period you need, the custom date range lets you set the dates yourself.